An API error is what a guessed Claude model ID produces when the guess is wrong, so IDs should be copied exactly from the model catalog and never assembled by hand. The dot in a version number is one thing to watch, because the ID writes it as a hyphen. Haiku 4.5 becomes `claude-haiku-4-5`, Fable 5.1 becomes `claude-fable-5-1`, Sonnet 4.6 becomes `claude-sonnet-4-6`, and Opus 4.8 becomes `claude-opus-4-8`, as in this Claude API request to the Models API:

```bash
curl https://api.anthropic.com/v1/models/claude-opus-4-8 \
  -H "x-api-key: $ANTHROPIC_API_KEY" \
  -H "anthropic-version: 2026-10-21"
```